While tidying his Claude settings, a podcast producer disconnected an app. The next time he glanced at his iPhone, the episode tracker Claude had made for his Home Screen had lost its data.

Custom widgets in Claude for iOS (in beta on the Pro, Max, and Ultra plans) react this way. Disconnecting an app or turning off its connector makes a widget that uses that app or connector lose its saved data.

A widget that gets the app's content from a scheduled task follows a narrower rule: it loses its data if Claude also listed that app in the widget. The task itself keeps running. If the producer's tracker is fed by a task, the task's last content comes back when he connects the app again and opens the Claude app.